**Rolling out a Word assistant when AI traffic already runs through a cloud platform**

Priya manages IT for a logistics company whose AI requests all go through Amazon Bedrock. The contracts team wants Claude inside Microsoft Word, and she assumes she must first create a Claude account for each of forty people.

That step is avoidable. Claude for Word, the add-in that brings Claude into Word, can connect through a third-party platform. When an organization routes its AI traffic through Amazon Bedrock, Google Cloud Vertex AI, Microsoft Foundry, or an LLM gateway, its admin can deploy the add-in without individual Claude accounts.

Priya's Bedrock setup qualifies, so she can deploy Claude for Word over that route. With such a connection, the models available in the add-in come from the platform and the admin's configuration, not from Claude.ai model access settings.